Content can be partly lost or wholly lost when a Claude Enterprise organization retrieves a cloud session transcript through the Compliance API, and the two cases are flagged at different levels. Partial loss affects a tool block that ran past the byte limit set by `tool_use_input_max_bytes` or `tool_result_max_bytes`. Total loss affects an entire message, one too large for the size bounds being an example. Check each block for `"truncated": true` to catch the first case, and each message for `"content_unavailable": true` to catch the second.